**`ANTHROPIC_VERTEX_PROJECT_ID` decides the project**

`ANTHROPIC_VERTEX_PROJECT_ID` names the Google Cloud project that Claude Code addresses its requests to on Google Cloud's Agent Platform (formerly Vertex AI). It takes effect even when another place carries a different project: the `GCLOUD_PROJECT` variable, the `GOOGLE_CLOUD_PROJECT` variable, or the credential file that `GOOGLE_APPLICATION_CREDENTIALS` points to. In Bash or Zsh, replace the placeholder with your GCP project ID:

```bash
export ANTHROPIC_VERTEX_PROJECT_ID=YOUR-PROJECT-ID
```